# Design note: which instruction files Claude Code's `/code-review` follows

A local review started with `/code-review` follows two kinds of instruction file, `CLAUDE.md` and `REVIEW.md`, under different conditions.

**`CLAUDE.md`.** The review follows your `CLAUDE.md`. This holds in an interactive session and also in a non-interactive `-p` run.

**Root `REVIEW.md`.** From Claude Code v2.1.333, the review follows the `REVIEW.md` at the repository root. The copy it uses comes from the default branch of your `origin` remote, as of your last fetch. If a teammate merged new review rules after you last fetched, fetch again before reviewing so that the review sees them.

**Subdirectory `REVIEW.md` files.** From v2.1.334, the review also follows the default branch's `REVIEW.md` files in most subdirectories that have committed changes. This applies when you pass a commit range or give no target:

```text
/code-review
/code-review HEAD~15..HEAD
```

**How rule violations are ranked.** Code that breaks a `CLAUDE.md` rule is a Nit, the lowest of three severities, alongside bugs that harm nobody, such as a misleading log message. One step up is Pre-existing, a bug already in the codebase that the change leaves untouched. At the top is Important, a bug that the reviewed change introduces or worsens and that should be fixed before merging.

The ranking affects what you see. In the terminal, below `max` effort on Fable models and Claude Opus 5.5 or later, nits and pre-existing bugs are hidden by default. Such a finding still appears if Claude marks it as a security problem or a `REVIEW.md` violation.